**Lab: plan a staging environment on Claude Platform**

**Goal.** Separate staging traffic from production with a workspace, which is a unit of the organization that has its own members, Developer API keys and resource limits.

**Task 1: decide who acts.** Your team has an organization admin, two organization developers and an organization user. Who creates the workspace?
*Answer:* The admin does, because no other role can create workspaces. The developers and the user must then be added by an admin.

**Task 2: create it.** Write down the clicks.
*Answer:* In the Claude Console, open `platform.claude.com/settings/workspaces` and click **Create workspace**. On the page that opens (`platform.claude.com/settings/workspaces/new`), enter "Staging", select a color that makes it easy to recognize and click **Create workspace** to finalize.

**Task 3: constrain it.** You set a spend limit and find no rate limit beside it. Is something broken?
*Answer:* Nothing is broken. Spend limits and rate limits for a workspace are configured on different Console pages.

**Task 4: issue keys.** One developer gets Workspace Limited Developer, the other gets Workspace Developer, and the user gets Workspace User. Who can create keys in Staging, and of which types?
*Answer:* Both developers can, and so can the admin, who inherits Workspace Admin. These three workspace roles can create personal keys and legacy workspace keys. Workspace User covers the playground only.

**Task 5: spot the exception.** Does the Task 4 answer hold in the Claude Code workspace?
*Answer:* It doesn't. Claude Code mints each user's key at sign-in, and keys can't be created there manually from the Console.